**`/teleport` and `/remote-control` in Claude Code**

`/teleport` pulls a cloud session into the terminal you are working in. `/remote-control` lets you continue the current local session from another device. The two Claude Code commands start from different places: `/teleport` begins with a session in the cloud and brings it to this terminal, whereas `/remote-control` begins with a local session and makes it usable from elsewhere.